**Q: I'm new to self-hosted Claude Managed Agents. I start a worker myself to act as the sandbox, and I want the agent to clean up a CSV. How do I hand it the file, and where does the result show up?**

Use the working directory for both directions. That directory is where the agent keeps its files inside the sandbox. When the sandbox is a worker that you start, put the CSV in the working directory before you send the message that asks for the cleanup. Afterward, read the result from the same directory.

The order matters: place the file first, send the message second, and read the output last. No API serves the working directory in self-hosted Claude Managed Agents, so with a worker you handle the files there yourself.